Kwame manages the laptops at a furniture retailer. The company's Claude Owner switched off app installs for the organization, yet Kwame notices a buyer running a Claude-built app on a company laptop while signed in to her personal account.

The organization settings for installing artifacts as apps (beta, Team and Enterprise plans) are Install as app, App permissions, and Full access to the computer. They apply only while that organization is selected in Claude, so they don't reach a personal account.

Device policy, delivered through mobile device management (MDM), covers this case. Its keys for Claude Desktop apply to every account on the computer and can only turn features off. Kwame sets a key to false on macOS or DWORD 0 on Windows. Where the organization settings and device policy differ, the stricter one applies, so his key holds even if the organization setting is later turned on.